Dispatchers at a heating-repair firm preferred the agent's earlier note on van routes to the rewrite it saved yesterday. Their developer searches for a single "revert" call and finds none.

Claude Managed Agents memory stores (beta) have no dedicated restore endpoint, so a rollback takes two steps. First retrieve the wanted memory version, the immutable snapshot saved at each mutation. Then write its `content` back. In Python, with `store`, the memory `mem` and the chosen `version_id`:

```python
version = client.beta.memory_stores.memory_versions.retrieve(
    version_id,
    memory_store_id=store.id,
)
client.beta.memory_stores.memories.update(
    mem.id,
    memory_store_id=store.id,
    content=version.content,
)
```

Update suits a memory that still exists. If the route note had been deleted, `client.beta.memory_stores.memories.create()` would write the content back instead. That works only while the wanted version is still retained, and past versions might be deleted after 30 days.